Kenji maintains a tooling library with a generic loop that fetches a page of results, reads the cursor and asks for the next page. He pointed it at the list of workspaces for a federation rule, asked for 5 results, and got all 12 back at once with no cursor. He suspects a bug.

The Claude API's beta List Federation Rule Workspaces endpoint is working as designed. `GET /v1/organizations/federation_rules/{federation_rule_id}/workspaces` returns all workspace enablements in a single response. It accepts the `limit` and `page` query parameters, but they have no effect, and `next_page` is always `null`.

Kenji can skip the loop here, make one request and read the whole `data` array. The request still needs an OAuth access token with the `org:admin` scope rather than an Admin API key.